# Decision guide: is this legal hold ready for release?

Releasing a legal hold ends the instruction to preserve, so custodians may start deleting. A mistimed release therefore exposes the company to spoliation arguments, meaning claims that evidence was lost or destroyed. The `--release` mode of the `legal-hold` skill, part of the litigation-legal plugin in Anthropic's claude-for-legal repository, is normally used at matter close and works through these questions.

**Is the matter really finished?** It must not be on appeal, must be unlikely to reopen, and the statute of limitations must have passed on related claims.

**Who is asking?** The skill reads `## Who's using this` in the plugin's `CLAUDE.md`. When the Role is Non-lawyer, it asks whether an attorney has reviewed the release.
- If yes, the work proceeds.
- If no, it prepares a one-page brief to take to an attorney: matter status, the reason for releasing now, exposure from related claims, appeal or limitations periods, the effect on custodians, what could go wrong, and questions to ask.

The release notice is not sent without an explicit yes.

**Who has authority, and from when?** Release authority must be confirmed, usually from the signer or the general counsel, along with a release date.

**What happens to the held material?** The retention instruction might return it to normal retention, keep preserving it for a defined period, or transfer it to archive.

**What is produced?** One formal paragraph: "The litigation hold issued [date] regarding [matter] is released effective [date]. Normal retention resumes." It is saved as `legal-hold-release.docx`, `history.md` gets an entry, and `_log.yaml` gets `released: [YYYY-MM-DD]`.